**`"server": "github"` in a `managedMcpServers` entry**

Setting `server` to `github` in a `managedMcpServers` entry makes Claude Desktop on third-party inference launch its built-in github-mcp-server as a local process:

```json
{
  "name": "GitHub",
  "server": "github",
  "clientId": "OAUTH_APP_CLIENT_ID"
}
```

The required fields are `server` and `name`, a unique display name that users see in connector settings. Versions before 20.10192.0 also require `clientId`. The server calls github.com, a GitHub Enterprise Cloud tenant on `ghe.com`, or a GitHub Enterprise Server instance from the device. Behind a proxy, it uses the proxy that the app resolves for the GitHub API host.